A researcher who starts dozens of Claude Code sessions a week generated a report on her working habits with `/insights`. The header showed two numbers, and she wondered whether half her history had been lost:

```text
200 sessions (412 total)
```

This header tells her that some sessions were left out of the analysis. One run of `/insights` in Claude Code analyzes at most 200 sessions that it hasn't seen before, and it skips sessions that are very short. Whenever sessions are left out, the header gives the analyzed count first and puts the total in parentheses. In her case, 200 sessions were analyzed out of 412. She should read the report's findings on friction and its suggestions as based on the first number, not on everything counted in the total.